A Claude Code session that delivers nothing to your OpenTelemetry backend may have a broken header-generating script. A failure, or output in the wrong form, stops all of that session's telemetry from arriving until the script is working again. Correct output is valid JSON in which header names and values are strings, as this line prints:

```bash
echo "{\"Authorization\": \"Bearer $(get-token.sh)\", \"X-API-Key\": \"$(get-api-key.sh)\"}"
```

The script in question is the one set as `otelHeadersHelper`, used with `http/json` and `http/protobuf` exports. To track down the cause, check the `otelHeadersHelper failed` warning.